The sample settings for connecting self-hosted Claude Managed Agents to a model gateway that you run are not a complete list of options. They cover the route, the request format, the model map and the credential. When you need something they leave out, look in the server's configuration reference, which lists further gateway settings such as `streaming`, and also the `inference.headers` setting.